Fatima administers accounts for a regional publisher. She has just sent a request to cancel an outstanding invitation to the company's Anthropic organization, and some JSON appeared on her screen. Before telling her manager it is done, she wants to know what success looks like.

Her request went to the Claude API's Delete Invite endpoint, `DELETE /v1/organizations/invites/{invite_id}`, a beta organization endpoint that deletes a pending invite. When the call succeeds, the HTTP status is 200 and the body resembles this:

```json
{
  "id": "invite_015gWxCN9Hfg2QhZwTK7Mdeu",
  "invite_id": "invite_015gWxCN9Hfg2QhZwTK7Mdeu",
  "type": "invite_deleted"
}
```

Fatima confirms three things: the status is 200, `type` reads `"invite_deleted"`, and `invite_id` shows the invite she meant to remove. The `id` field repeats the same value and is deprecated, so she relies on `invite_id`.